An empty subagent list and a disabled advisor after a type change in Claude Managed Agents (beta) point to one cause. The update that moved the agent from `coordinator` to `multiagent_20261001` left those settings out, and that update replaces the entire `multiagent` block. To retain the model that the agent consults for guidance, include a line like this one:

```json
"advisor": { "type": "enabled", "model": "claude-opus-5-6" }
```

The agents it delegates to must be resent in `subagents.predefined_agents`. Amazon Bedrock supports only `coordinator`, without advisor models.